Version 5.2 is written with hyphens in model IDs, ending in `-5-2`. A Python project leaving Claude Mythos 5 for Claude Mythos 5.2 therefore appends that last digit:

```python
model = "claude-mythos-5"  # Before
model = "claude-mythos-5-2"  # After
```

A project leaving Claude Opus 5 for Claude Fable 5.2 changes the family name too, so `model = "claude-opus-5"` turns into `model = "claude-fable-5-2"`. Check first that the organization has access to Claude Mythos 5.2, which is limited to verified organizations.